Nadia's mobile app lives in one folder, and her company's shared design library lives in another. Her Python script copies the library into the app folder before each run so that Claude can read it.

The copy step is unnecessary with the Python Agent SDK. `add_dirs` in `ClaudeAgentOptions` (`list[str | Path]`, default `[]`) lists additional directories Claude can access. The SDK passes each entry to Claude Code as `--add-dir`.

```python
from claude_agent_sdk import ClaudeAgentOptions

options = ClaudeAgentOptions(
    cwd="/work/mobile-app",
    add_dirs=["/work/design-library"],
    setting_sources=["project"],
)
```

There is more to it than file access. With the `project` setting source, selected above through `setting_sources`, Claude Code also loads each added directory's skills, commands, and subagents. Nadia checks what the design library defines, since those items come along with the folder.